After updating the model in his invoice-extraction service, a backend developer named Kwame finds that requests are being rejected with an error. His code forces the model to call a tool so that the results come back in a predictable shape.

The cause is the `tool_choice` setting, which governs the model's use of tools in a request. Anthropic's changelog states that the `tool_choice` types `any` and `tool` return a 400, an HTTP error status, on Claude Fable 5.1 and Claude Mythos 5.1. Kwame moved to Fable 5.1 while still sending type `tool`, so the 400 is the documented behavior.

The changelog's advice is to "use strict tool use or structured outputs instead". Kwame should search his code for requests that set `tool_choice` to type `any` or `tool`, and rewrite each one with strict tool use or structured outputs.